A helpdesk team must switch effort and add a tool once per long agent session, and two engineers disagree about when. One would bundle the changes with the request that triggers compaction; the other would wait one more request.

Anthropic measured this on long issue-triage sessions that moved from low to default effort and added one tool. Cost per session was:

- $0.95 USD mid-session
- $0.92 USD on the request that triggered the compaction
- $0.75 USD on the first request after it

The triggering request still carried the whole conversation and wrote it to the prompt cache again, so it saved little. Accuracy stayed within run-to-run noise.

That test used an earlier Claude model without the prefix check. On a model that runs it, editing `tools` can return a 400 error, so the tool goes in a message instead (beta).